Pasting source files into messages worked for a weather-app team until they asked their agent to trace a bug across dozens of files. Their Go orchestrator needs to hand the agent the whole GitHub project instead.

With Claude Managed Agents, a GitHub repository is mounted as a session resource, something supplied when the session is created. In the Go SDK's beta `client.Beta.Sessions.New` call, it goes in `Resources` as an `OfGitHubRepository` entry:

```go
session, err := client.Beta.Sessions.New(ctx, anthropic.BetaSessionNewParams{
    Agent:         anthropic.BetaSessionNewParamsAgentUnion{OfString: anthropic.String(agent.ID)},
    EnvironmentID: environment.ID,
    Resources: []anthropic.BetaSessionNewParamsResourceUnion{{
        OfGitHubRepository: &anthropic.BetaManagedAgentsGitHubRepositoryResourceParams{
            URL:                "https://github.com/org/repo",
            MountPath:          anthropic.String("/workspace/repo"),
            AuthorizationToken: "ghp_your_github_token",
        },
    }},
})
```

`URL` identifies the repository, `MountPath` sets where it is mounted, and `AuthorizationToken` carries the GitHub token. Only `MountPath` is wrapped in `anthropic.String`. The agent must already exist, since the session refers to it by ID.